Writing or running Playwright, Puppeteer or Selenium scripts calls for a browser that code can control directly. The TinyFish plugin in the Claude marketplace meets this need by starting a stealth Chrome session remotely and driving it over CDP (Chrome DevTools Protocol). The component to use when a task needs this programmatic control is tinyfish-browser.